`Base64ImageSourceMediaType::Png` is an example of the media type argument that two image constructors expect in the Anthropic Rust SDK (beta). `ImageBlockParam::from_bytes()` and `ImageBlockParam::from_base64()` take it second, after the image data. `ImageBlockParam::from_url()` has no such argument and receives just the address:

```rust
let chart = tokio::fs::read("chart.png").await?;
ImageBlockParam::from_bytes(chart, Base64ImageSourceMediaType::Png);
ImageBlockParam::from_base64("iVBORw0KGgo=", Base64ImageSourceMediaType::Png);
ImageBlockParam::from_url("https://example.com/photo.jpg");
```

Each call creates an image block for a Claude API message.